# How to get started with Claude on claude.ai

## Register

1. Go to claude.ai.
2. Select **Continue with Google**, or enter your email address.
3. Follow the prompts until registration is complete.

Come back to the same address whenever you want to begin a new chat or return to an earlier one.

**Exception for agency staff.** If your agency uses Claude for Government, you don't need to create an account, because your agency's administrators set up access. Claude for Government is the product through which an agency sets up and manages Claude, with tenant, organization, seat, and credit administration.

## Give Claude access to your data

If you want Claude to see your calendar, files, codebase, or Slack messages, add a connector. Connectors are the feature that links Claude to your tools and data, and they reach Slack, GitHub, Google Drive, Microsoft 365, or any server that uses MCP, an open standard.

Every Claude plan has access to the Connectors Directory. On a Free plan you can also add one custom connector. Plans and prices are compared at claude.com/pricing.

## Learn the products

Claude Academy, at academy.claude.com, offers guided courses at no cost and awards certificates of completion. The courses run from everyday Claude use through Cowork (handing Claude a goal on your desktop), Claude Code (coding in the terminal and IDE), and the API.